**Reporting tools in the Cashfree connector**

The Cashfree connector for Claude includes four reporting tools, shown in its Claude marketplace tool list:

```
generate_recon_report
generate_summary_report
get_report_status
download_report
```

Two of them are named for generating a report, one for getting a report's status and one for downloading a report. Reconciliation reports are among the merchant dashboard data that the listing says users can access through Claude.